Sampling in the Model Context Protocol (MCP) allows LLM calls to happen nested inside other MCP server features, which is how it enables servers to implement agentic behaviors. The protocol does not mandate a particular user interaction model for it. Each implementation is free to expose sampling through whatever interface pattern suits its needs. Sampling is deprecated as of protocol version `2026-07-28`, and new implementations should not adopt it.